A Model Context Protocol (MCP) client that displays what a server supports could send three probes: `tools/list`, `prompts/list` and `resources/list`. Specification version 2026-07-28 offers a shorter route, in which a single request brings back the capabilities along with the server's identity and the protocol versions it supports. Clients aren't required to take this route to use the server, but for presenting server information the handy method is `server/discover`.